**With Anthropic's sample Python check for bash tool commands, would `echo $HOME`, an empty string and `cat data.txt|grep x` all be refused?**

The first two would, and the third gets through.

```python
import shlex

ALLOWED_COMMANDS = {"ls", "cat", "echo", "pwd", "grep", "find", "wc", "head", "tail"}
SHELL_OPERATORS = {"&&", "||", "|", ";", "&", ">", "<", ">>"}


def validate_command(command):
    try:
        tokens = shlex.split(command)
    except ValueError:
        return False, "Could not parse command"

    if not tokens:
        return False, "Empty command"

    executable = tokens[0]
    if executable not in ALLOWED_COMMANDS:
        return False, f"Command '{executable}' is not in the allowlist"

    for token in tokens[1:]:
        if token in SHELL_OPERATORS or token.startswith(("$", "`")):
            return False, f"Shell operator '{token}' is not allowed"

    return True, None
```

`$HOME` fails because later tokens can't start with `$` or a backtick or match an operator. Empty and unparseable input fails earlier. But `shlex.split` leaves `data.txt|grep` as a single token, so that pipe goes unnoticed. The check is no enforcement boundary for Claude's bash tool; isolate the session in a container or virtual machine.